**I'm new to Rocket Money's Rowan. How does the team plan to decide how far it should expand?**

The plan, according to Aaron Dignan, Rocket Money's VP of Product & AI, is to set firm limits. Asked by Anthropic in a Q&A where the company wants to take Rowan, its Claude-based financial assistant, he said the scope within money alone is almost endless, so the discipline is staying focused rather than saying yes to everything. Dignan believes specialization is what keeps each AI agent focused and high quality. For that reason, he said, Rocket Money "will put real walls around what Rowan is and stay focused."